**My `helm install` failed partway through reinstalling the Managed Agents sandbox chart on GKE. I usually `helm uninstall` and start clean. OK here?**

Don't. For self-hosted Claude Managed Agents, `helm uninstall` deletes the sandboxes' network policies, which the `v1beta1` recovery reinstall is meant to keep. Fix whatever caused the failure, then run the whole reinstall sequence again from the top directory of your server's release archive, using your environment's names, values files, and `--set` options:

```bash
kubectl -n cma delete sandboxtemplates,sandboxwarmpools --all
kubectl -n cma delete secret -l owner=helm,name=cma
helm install cma kubernetes/chart --namespace cma -f cma-values.yaml --wait
kubectl -n cma rollout restart deployment
```

If the only conflict is on `.spec.replicas`, add `--force-conflicts` to the `helm install` line when you repeat it.